An owner running a campaign that mixes social posts and emails gets two kinds of output. Social rows come back with drafted captions and are staged as posts in HubSpot. Emails arrive as plain text, made up of a subject, a preheader and a body, and are displayed inline for the owner to paste into whatever email tool they use. This split is the example workflow described in the gotchas file for canva-creator, a skill in Anthropic's small-business plugin.